**Making room for new hires**

Five new employees start on Monday at a software company that recently set up its Claude Enterprise organization. Nadia, the organization's Primary Owner, is composing an email to Anthropic to ask for more capacity so the newcomers can use Claude.

She can add the seats herself. After initial setup, Owners and Primary Owners of an Enterprise organization can self-serve additional seats:

1. Go to Organization settings > Organization and access.
2. Find Total seats.
3. Click "Manage."

From there Nadia can add the five seats her new colleagues need. If she is away, a colleague who holds the Owner role can do the same. The Claude Help Center article "Purchase and manage seats on Enterprise plans" covers seats in more detail.